**Blood count and kidney thresholds for trial entry**

Hemoglobin ≥9 g/dL, platelets ≥100 × 10^9/L and ANC (absolute neutrophil count) ≥1.5 × 10^9/L are the blood values; for the kidneys, either serum creatinine ≤1.5 × ULN (upper limit of normal) or Cockcroft-Gault creatinine clearance ≥50 mL/min. These figures belong to "Laboratory Values for Inclusion", a table of 15 parameters that Claude builds when organ function requirements are complex, citing it as "Adequate organ function as defined in Table X". Listing the values directly is the alternative. The clinical-trial-protocol skill in Anthropic's repository anthropics/healthcare gives these instructions, and its protocols are preliminary drafts.